For a slow tool to run async in the Claude Messages API, Claude has to call it directly. Setting `allowed_callers` to `["direct"]` on the tool achieves that, and so does leaving the field out. With programmatic tool calling, where code written by Claude makes the call, async isn't possible. Answering such a call with `status: "running"` yields a 400 error that quotes ``a `tool_result` for a call made by a program``.